**Tracking a direct EFS application through the Claude API**

*My customer applied to Anthropic for Enterprise Frontier Safeguards. I plan to poll until the API shows either approved or declined. Will that work?*

Polling catches success, but the response might not show a decline, so ask the customer where their application stands. Retrieve the user profile on a schedule with `GET /v1/user_profiles/{id}`, or in Python:

```python
client = anthropic.Anthropic()

profile = client.user_profiles.retrieve(profile_id)
```

Check three feature statuses: `storage`, `cmek` and `human_review_exemption`. For a customer who applies directly for Enterprise Frontier Safeguards (EFS), all three turn `active` once two things have happened: Anthropic has approved the customer, and the customer has accepted the EFS terms in the Verification Portal.